Two kinds of unwanted material can be kept away from Claude in a large repository, and Claude Code has a separate setting for each. To stop Claude from opening vendored dependencies, generated code, or build output, add `Read` deny rules under `permissions.deny`. To keep out the CLAUDE.md instructions of packages that you never touch, such as another team's package, list them in `claudeMdExcludes`. That exclusion list is static and is not a per-task switch.